**Briefing: Gen Sage in the Claude marketplace**

Gen Sage is a plugin listed in the Claude marketplace on claude.com. Its page is at claude.com/marketplace/plugins/gen-sage, in the plugins part of the marketplace.

**Label.** The Gen Sage listing carries the label "Anthropic verified", shown next to the plugin's description.

**Description.** The listing sums up Gen Sage in one line: "Safety for Agents - Agent Detection & Response (ADR) for AI agents". The first half of that line, "Safety for Agents", states the plugin's theme. The second half names what Gen Sage provides, Agent Detection & Response, and what it is for, AI agents.

**The abbreviation.** In the Gen Sage listing, ADR stands for Agent Detection & Response. The word "agent" appears three times in the description: in the phrase "Safety for Agents", in the expansion of ADR, and in the closing words "for AI agents".

**Attribution.** The phrases "Safety for Agents" and "Agent Detection & Response (ADR)" are the listing's own wording for Gen Sage, so an accurate summary reports them as the way the marketplace listing describes the plugin.